# Delegation to subagents in Claude's latest models

In an agentic system, a subagent is a specialized agent that takes on part of a task for a main agent. Claude's latest models orchestrate subagents natively: they notice when a piece of work would gain from being handed to a specialist, and they hand it over proactively. A developer therefore doesn't have to write an instruction such as "delegate this". The developer's work lies in making subagent tools available and describing them well in the tool definitions.

The appetite for delegation varies between model versions. Claude Opus 4.6 has a strong tendency to use subagents, and it might start them when working directly would be simpler. Code exploration is the standard illustration: the model might spawn subagents to look through a codebase when a direct grep call is quicker and sufficient. Claude Opus 5 is also readier to delegate than the models before it.

When subagent use becomes excessive, the fix is made in the prompt, by stating when subagents are warranted and when they aren't. Anthropic offers this sample:

```text
Use subagents when tasks can run in parallel, require isolated context, or involve
independent workstreams that don't need to share state. For simple tasks, sequential
operations, single-file edits, or tasks where you need to maintain context across steps,
work directly rather than delegating.
```

The first sentence names three conditions that favor delegation: parallel execution, isolated context, and workstreams that share no state. The second names four that favor direct work: simple tasks, steps that run in sequence, edits confined to one file, and tasks where context has to carry from step to step.